Many "new" state privacy laws are 90% CCPA with tweaks: that is the claim behind one scoping instruction in Anthropic's claude-for-legal repository. If most of a law repeats what a company already complies with, the part to identify is the delta from that existing compliance, not the full text of the statute. The instruction appears in the first step of reg-gap-analysis, the privacy-legal plugin's skill for diffing regulations against privacy policy and practice.